Final figures, and not proposed ones, belong in a payroll journal entry, and there are two ways to obtain them. The payroll provider supplies them whenever they can be pulled from there. For a payroll the business owner ran by hand, the owner's confirmation of the final gross amount and tax amounts has to come before anything is posted. Anthropic's small-business plugin gives Claude these instructions in its payroll-prep skill.